A finance operations analyst at a media company already pays Anthropic invoices each cycle. Engineering wants to adopt a partner's agent product, and he asks whether the Claude usage inside it can be charged by Anthropic as well. Cosmos by Harness, a software factory platform powered by Claude, supports linked billing, a feature that is in beta. It comes with a condition: Anthropic must bill the company's Claude Platform organization directly. If that holds, the organization can be linked in Cosmos by Harness, and Anthropic then bills the customer for the Claude usage that takes place there. The analyst's first step is to confirm that Anthropic bills his company's Claude Platform organization directly, since the linking option depends on it.